`BLOCKED` and `FAIL` are deliberately separate verdicts in Verifiable React, the todo sample in anthropics/cwc-workshops. `BLOCKED` means that the runner couldn't observe, and `FAIL` means that it observed and the result was wrong. When in doubt, the runner fails. The sample's reasoning is that a false PASS ships bugs, while a false FAIL costs only one more look.